When a GitHub pull request has failing checks, merge conflicts or review feedback to address, Anthropic's Claude Ship has an agent that works on those three things. Approving or merging the pull request is outside its role, as it is designed to do neither. That agent, released in public beta on November 23, 2026 for Team and Enterprise plans, is PR Steward.